**Which thinking blocks can any Claude model read?**

Some reasoning is usable wherever the conversation goes next. A thinking block from Claude Sonnet 5 is read by Claude Fable 5.2, by Claude Haiku 5.5, and by every other Claude model. The reverse isn't true: send Fable 5.2 blocks to Sonnet 5 and it answers without them. This asymmetry applies to Claude Opus 4.8, Sonnet 5, Haiku 4.5, and earlier Opus, Sonnet, and Haiku models, which accept blocks solely from one another.